**When a click or scroll names no location**

Acting where the pointer already sits is a valid request in Claude's computer use tool. The call simply comes with no point, and a desktop driver skips its coordinate scaling because there is nothing to scale. In the beta computer toolset, this shows up as a missing `coordinate`: `None` in a Python `left_click`, null or undefined in TypeScript. The same call may ask for a held modifier such as `"shift"`, which arrives in `input.text`.

```python
def left_click(
    self, context: BetaToolsetCallContext, input: BetaComputerLeftClickInput
) -> None:
    # display is your own desktop wrapper; None clicks at the cursor
    self.display.click(input.coordinate, input.text)
```